Aiko is setting up an agent to draft follow-ups for her recruiting agency. Email isn't wired yet, so she needs the agent to record its messages instead of sending them, and she needs a way to catch messages that come out half-finished.

Anthropic's launch-your-agent skill, a Claude Code skill for building on Claude Managed Agents, sets up its outbox mock with two pieces. The outbox is a folder where the agent writes each would-be action as a JSON file.

The first piece is one line in the system prompt, where X stands for the thing that can't yet be sent:

"You cannot send/post X directly yet. For each action you would take, write the exact payload to the outbox instead."

The second is a rubric criterion stating that every outbox payload is complete and matches the schema. For Aiko's emails, the skill's template schema requires `to`, `subject` and `body_markdown`.